**Making Claude Code halt on a plain `host:port` proxy value**

Suppose `HTTPS_PROXY` or its lowercase form `https_proxy` holds a bare `host:port`, and you want Claude Code to stop at startup over it, including in launches that have no terminal. The environment variable that forces this stop is `CLAUDE_CODE_DISABLE_PROXY_SCHEME_REPAIR`, given the value `1`. Two conditions apply: the installed version must be Claude Code v2.1.327 or newer, and the variable has no effect when it sits in project or local settings.

```powershell
$env:CLAUDE_CODE_DISABLE_PROXY_SCHEME_REPAIR = "1"
claude
```